Three kinds of credential can read a Claude Console organization's legacy usage and cost reports. The first is an access token that has the `org:admin` scope. The second is a personal or service account key with organization scope, not single-workspace scope. The third is a Console Admin API key, recognizable by its `sk-ant-admin01-...` form. All three count as Admin API credentials, and they are required because the Usage and Cost API's endpoints sit inside the Admin API.